A home-renovation estimator splits each quote among subagents for plumbing, wiring and flooring. To tell their activity apart, the developer instructed each one to begin its output with a tag like `[WIRING]` and wrote a filter that sorts on those tags. Anything untagged lands nowhere.

Claude Managed Agents (beta) already separates that activity. In a multiagent session, session threads are per-subagent event streams, found under `/v1/sessions/{session_id}/threads`. A `GET` on that path (ListThreads, paginated) lists the session's threads. Given the wiring subagent's `thread_id`, `GET .../threads/{thread_id}/events` lists its past events and `GET .../threads/{thread_id}/stream` follows it over server-sent events (SSE).

The tags and the filter can be dropped. In Python and TypeScript the methods sit under `client.beta.sessions.threads`; raw HTTP needs `anthropic-beta: managed-agents-2026-04-01`.